Dmitri added a step to his appliance-manual search in which Claude puts the retrieved passages in a better order. The ordering improved, but repair technicians now watch a spinner while Claude writes each chosen passage out again in full.

That step is LLM-based re-ranking, and the delay has a clear cause. Asking Claude to return full text chunks is inefficient, because the caller waits for Claude to copy large amounts of text. The Claude Academy course "Claude with Amazon Bedrock" recommends assigning each text chunk a unique ID ahead of time, then asking Claude to return only those IDs in the correct order.

Dmitri gives every chunk of every manual an ID, sends each ID alongside its text in the prompt, and asks for IDs back. Some added latency remains, since re-ranking still waits for Claude's response.